A slug, in the `matter-workspace` skill of Anthropic's litigation-legal plugin, is the short name that identifies a matter and names its folder. Slugs are lowercase with hyphens, and the skill gives these examples:

```
acme-msa-2026
zenith-renewal
vendor-xyz-nda
```

If one slug is reused across an archived matter and an active matter, the archived one is preserved under `_archived/<slug>/`.